**Q: I assumed that with the Claude API one user question meant at most one tool call. My app runs the tool Claude asks for, sends the result back, and shows whatever comes next as the answer. Sometimes what comes next is another tool request. Is that a bug?**

It isn't a bug. When an application built on the Claude API offers several tools, a single question can require Claude to use more than one of them, one after another. Claude asks for a tool, reads the result, and may then ask for a different tool before it writes a final answer. The outcome is a conversation of several turns behind one user question. Your code has to manage these repeated requests automatically, so stopping after the first tool result is not enough.